An investor holds exactly half the shares of a startup whose engineers want to contribute to the Anthropic SDK for Rust, and the startup's operations lead asks whether that stake ties the two firms together. It matters because the project's Individual Contributor License Agreement v2.2 treats a contributing legal entity and the entities linked to it by control as a single Contributor. The agreement gives "control" three alternative meanings: (i) the power, direct or indirect, to cause the direction or management of the entity, whether by contract or otherwise; (ii) ownership of fifty percent (50%) or more of the outstanding shares; or (iii) beneficial ownership of the entity. Half of the outstanding shares meets the second test, so the investing firm controls the startup under this definition.